**SEP-2567: the model carries the ID**

SEP-2567 (created 2026-03-11) shifts a responsibility in the Model Context Protocol (MCP). With implicit session state the server tracked the identifier; with explicit IDs the model must thread a value such as `basket_abc123` through every relevant tool call. The proposal names two failure modes. The model may hallucinate a slightly wrong ID, or the ID may fall out of context when the conversation is compacted, meaning summarized with older content discarded.